A museum is adding two Claude-powered features: a kiosk where visitors ask about exhibits, and an overnight job that writes archive descriptions nobody reads until morning. The developer has limited time for performance work and must decide where the speed of the opening words matters.

Time to first token (TTFT) is the relevant measure. It is the time between a model receiving a prompt and generating the first token, or smallest unit, of its output, and it is an important indicator of responsiveness. TTFT matters particularly for interactive applications, chatbots and real-time systems, where users expect quick initial feedback. The kiosk fits that description, since a visitor is standing at the screen waiting, and a lower TTFT there makes the experience more seamless and engaging. The overnight job has no one watching, so the kiosk gets her attention first.